**Holding Claude Code to a 200K context window**

To stop Claude Code from using 1 million tokens of context, one variable covers both kinds of model. Those with a native 1M window, including Sonnet 5 and later and Opus 4.7 and later, are handled as 200K models, and the `[1m]` variants no longer appear in the model picker. A settings file or the shell can carry the variable, which is `CLAUDE_CODE_DISABLE_1M_CONTEXT` with the value `1`.

```bash
export CLAUDE_CODE_DISABLE_1M_CONTEXT=1
claude
```